Nine top-level JSON fields describe a behavioral eval case for a commerce agent: `id`, `priority`, `difficulty`, `tags`, `skip`, `state`, `turns`, `expected`, and `notes`. The id follows `<flow>-<nnn>-<behavior>`. Priority is critical, high, medium, or low, while difficulty is easy, medium, or hard. In `notes` the author records what the case pins and the fixture fact that decides it.

```json
"id": "<flow>-<nnn>-<behavior>"
```

This shape, along with the scorer names, is defined in one place, which the `/author-commerce-evals` command points to: the commerce-evals skill of the commerce-builder plugin in anthropics/commerce-agents.